**Q: What actually happens in the first stage of Anthropic's prior-auth-review-skill?**

The first stage is Subskill 1, Intake & Assessment, and Claude runs it by reading and following `references/01-intake-assessment.md`. The skill, which lives in the anthropics/healthcare GitHub repository, lists six steps for it. Claude collects the prior authorization request information, validates provider credentials and codes, searches coverage policies, extracts clinical data, assesses medical necessity against the policy criteria, and generates a recommendation of APPROVE, DENY or PEND. The skill's README adds that these are draft recommendations requiring human review, and it says that in default mode the AI recommends only APPROVE or PEND, with decision logic configurable in `rubric.md`.